**`"dontAsk"` as Claude Code's default permission mode**

`"dontAsk"` is a value of Claude Code's `permissions.defaultMode` setting that auto-denies every call that would otherwise prompt. A mod you installed can still approve some of those calls. Several things continue to run in this mode: file reads inside your working directories, other actions that need no approval, and pre-approved tools. Reads from network paths are the exception to that list.

```json
{
  "permissions": {
    "defaultMode": "dontAsk"
  }
}
```